**The `thinking-display-titles-2026-12-01` beta header**

`thinking-display-titles-2026-12-01` is the beta header required for the `"titles"` value of `thinking.display`, the Claude Messages API field that picks the text held by thinking blocks. Under `"titles"`, a progress update block carries at most one title. A reasoning block carries zero or more thinking titles, on the condition that the response is streamed. Code that reads these blocks should expect either kind to arrive with no title.

```json
"thinking": {"type": "adaptive", "display": "titles"}
```